**Q: Can someone show me plain Python for splitting text by character count, with a little repeated text between pieces? It's for a RAG pipeline on the Claude API.**

That is size-based chunking with overlap. This basic implementation defaults to 150 characters per chunk and 20 characters of overlap:

```python
def chunk_by_char(text, chunk_size=150, chunk_overlap=20):
    chunks = []
    start_idx = 0
    while start_idx < len(text):
        end_idx = min(start_idx + chunk_size, len(text))
        chunk_text = text[start_idx:end_idx]
        chunks.append(chunk_text)
        start_idx = (
            end_idx - chunk_overlap if end_idx < len(text) else len(text)
        )
    return chunks
```

Each pass takes up to `chunk_size` characters and appends them to the list. The next chunk then starts `chunk_overlap` characters before the previous one ended, which creates the repeated text. Once a chunk reaches the end of the text, `start_idx` is set to `len(text)` and the loop stops.